About once a minute is the right pace for repeatedly polling the Claude Admin API's legacy usage and cost reports, though stepping through the pages of one result may run faster. Paging comes up often, since a response holds 60 minute buckets, 24 hour buckets or 7 day buckets by default, and never more than 1,440, 168 or 31 respectively. Follow `next_page` until `has_more` turns false. The parameter behind those bucket counts is `limit`.